Every evening, Tomás opens Claude Code, types the same request to go through his team's data files, and copies the answer into a report. He would like his own program to do this without him at the keyboard, but he worries that calling it from code means giving up abilities he relies on.

The Claude Agent SDK is the tool for this. The Claude Cookbook tutorial "The chief of staff agent" (September 12, 2025), whose text calls it the Claude Code SDK, states that the SDK has feature parity with Claude Code. A developer can use all of Claude Code's capabilities programmatically and headlessly, meaning that code drives the agent instead of a person. In Python, Tomás imports `ClaudeAgentOptions` and `ClaudeSDKClient` from `claude_agent_sdk`, sends his request with `agent.query(...)`, and reads the results from `agent.receive_response()`.